# dpa-review and dsar-response Compared

Privacy Legal is a Claude marketplace plugin, found at claude.com/marketplace/plugins/privacy-legal. According to its listing, it triages processing activities, generates Privacy Impact Assessments (PIAs) and monitors policy drift against practice. It also reviews Data Processing Agreements (DPAs) as controller or processor and drafts Data Subject Access Request (DSAR) responses within statutory timelines. Those last two jobs correspond to two components, dpa-review and dsar-response.

| | dpa-review | dsar-response |
|---|---|---|
| What it takes up | A Data Processing Agreement | An access, deletion, portability or correction request |
| Main task | Reviewing the agreement against the user's DPA playbook | Walking through the request and drafting the response |
| Method | Detects the user's role, then applies the matching half of the playbook | Verifies identity, locates data system by system, assesses exemptions |

With dpa-review, the deciding question is which side of the agreement the user is on. The component works out automatically whether the user is the processor or the controller, and that finding determines which half of the playbook is applied. A user can invoke it by saying something like "review this DPA".

With dsar-response, the work is a series of steps toward a drafted reply. Identity verification, a search for the data across each system in turn and an assessment of exemptions are among them. Despite the name, the component is not limited to access requests, since deletion, portability and correction requests are also within its scope.